**Worked example: tracing a decision through `budget-impact`**

Suppose someone using the chief of staff agent, a Claude Agent SDK example in the anthropics/claude-cookbooks repository, wants to weigh hiring two engineers. The agent's `budget-impact` slash command covers this kind of question. Its prompt starts with this line:

```
Use the financial-analyst subagent to analyze the budget impact of: $ARGUMENTS
```

The `$ARGUMENTS` placeholder stands for the decision in question. With the hiring decision in its place, the instruction would read "Use the financial-analyst subagent to analyze the budget impact of: hiring two engineers". The line settles who does the work as well as what is studied: Claude is told to delegate the analysis to the subagent named financial-analyst, a separate agent that handles the delegated job.

The remaining lines shape the result. For the hiring case, the command would ask for the total one-time and recurring cost of the hires, their impact on monthly burn rate (the pace of spending), and the change in runway (how long the money lasts) in months. It would also ask for an ROI, or return on investment, analysis if applicable, alternative options to consider, and risk factors.

Presentation is covered by the prompt's final line:

```
Format the response with clear sections and specific numbers. Include a final recommendation.
```

A response that follows this instruction would be divided into clear sections, would give specific numbers for matters such as cost and runway, and would include a final recommendation about the two hires.